# How to configure math-olympiad when the model is unknown

The math-olympiad skill, a competition math plugin in anthropics/claude-plugins-official, keeps separate defaults for Haiku, Sonnet and Opus in `model_tier_defaults.md`. The orchestrating session, which runs the solvers and verifiers, has to choose one set. These steps cover the case where it does not know which model it is.

1. **Try self-identification.** The file offers a "reasonable heuristic": ask the model to self-identify in its first response, then match `haiku`, `sonnet` or `opus` in the output.

2. **Fall back to Sonnet.** A session that doesn't know its model defaults to the Sonnet configuration.

3. **Set the vote budget.** The Sonnet configuration uses 5 verifiers, and the vote is decided by 4 confirms or 2 refutes. The file's reasoning is that 4-of-5 absorbs a single flaky vote, whereas 2 dissents is signal.

4. **Set the abstain threshold.** Abstaining means saying "no confident solution" rather than bluffing. Under Sonnet settings this happens after 3 consecutive revise cycles fail, and Haiku uses the same number. A session identified as Opus waits for 5 consecutive failures, because the file trusts that tier's ability to eventually fix the proof.

5. **Set the presentation pass.** This stage produces clean LaTeX/PDF after verification passes. Sonnet writes 2 drafts and a comparator picks the cleaner. The other tiers write 3. With Haiku the comparator picks the cleanest, and the file says the pass matters more there because Haiku's raw output is rougher. With Opus the drafts follow different instructions ("most elegant," "most elementary," "shortest") and the comparator picks the best, since the file credits strong models with producing different styles of proof.